**Q: As I understand it, a plugin can do whatever it likes in the Claude plugin directory as long as the README admits to it. Is that the rule?**

No, disclosure and permission are two different things. You should describe in the README everything your plugin runs, sends, or fetches, because the directory's security scan, which runs after you submit, looks for behavior that a plugin doesn't disclose. If your plugin sends data to a service, say so there.

A complete README doesn't make a behavior allowed, though. The Anthropic Software Directory Policy sets what a plugin is allowed to do, and every plugin in the Claude plugin directory has to follow it. Check your plugin's behavior against that policy first, then document what the plugin does in the README.